No second credential is needed to move from reading Claude Enterprise chat messages and files to reading local or remote session transcripts in Anthropic's Compliance API. One Compliance Access Key covers them all, provided it carries `read:compliance_user_data`. The reach stops at Claude Enterprise content: prompts and model responses from Claude Console workloads, or from Claude API calls authenticated with an API key, are not exposed. A flagged message is the lone exception, and it comes back from the Safety Cases API.